The "Your organization" tab in Claude's Skills directory is available on Team and Enterprise plans. It lists the skills that are available to the entire organization. Two sources feed the list: skills that organization owners have provisioned centrally, and skills that colleagues have published to the organization.